**I don't write code at all. Am I right that Claude Cowork is meant for people like me, doing ordinary office work?**

Yes. Anthropic describes Claude Cowork as offering agentic capabilities for non-technical knowledge work. In practice, that means you give Claude access to your local files and let it complete tasks autonomously. The venture capital firm Airtree is one example of this kind of use: Partner Jackie Vullinghs told Anthropic that the firm's investment team used Cowork for research and board meeting summaries, and that its marketing team used it for reporting. Vullinghs also said Cowork's accessible UI made it easy for the team to onboard.